**`audioOption.connect` and `startAudio()` in the Zoom Video SDK for Windows**

`audioOption.connect` should be set to `false` during join, according to the audio connection timing advice in the Zoom plugin's `video-sdk/windows` skill:

```cpp
audioOption.connect = false;
```

The app then calls `startAudio()` later, inside the `onSessionJoin` callback. The skill lists this two-step sequence among its key learnings for the Zoom Video SDK for Windows and refers to its Production Guidelines in `examples/dotnet-winforms/README.md` for more detail.